**Watching one agent improve, starting from plain chat**

An agent with no tools and no state can only chat. That is the baseline a participant sees when every toggle is off and `system_prompt` is the sole Claude Agent SDK (Python) primitive involved. From there, a single switch in `config.py` is flipped before each new run of the same task, for four runs in total. The baseline is stage 0, and the full sequence through stage 3 is the guided demo, Part 1 of the Agent SDK Workshop.